**Q: Does the Anthropic Ruby SDK have a Microsoft Foundry client? And can I pass middleware to the AWS clients?**

Yes to both, depending on which version you have installed. The Microsoft Foundry client arrived in version 2.5.0 of the Anthropic Ruby SDK, released on 2026-11-04. The `middleware:` option came to the AWS and Bedrock Mantle clients a few days later, in version 2.7.0 on 2026-11-09.

In practice, 2.5.0 is the minimum for Foundry, and 2.7.0 is the minimum for passing `middleware:` to the AWS client or the Bedrock Mantle client. Any release from 2.7.0 onward comes after both changes.